**Q: A brief network blip made `sessions.events.send` fail while returning a tool result, and my Managed Agents client just quit. Is that expected, and is there a sturdier pattern?**

That is how the basic streaming loop for custom tools behaves: it stops on a failed send. The TypeScript reference custom tool loop for Claude Managed Agents (`@anthropic-ai/sdk` 1.19.0 or later) retries instead. It raises the SDK's own retry count:

```typescript
const sessions = client.withOptions({ maxRetries: 10 }).beta.sessions;
```

Its `send` helper then handles any remaining `Anthropic.APIError`. It waits 10 seconds and tries again on 5xx, 408, 409, 429 or an error with no status. It throws on 401 and 403. Any other status below 500 means a retry cannot change the answer, as with an archived session, so the helper logs the refusal and drops the event.